**We call `client.messages.create` in a dozen places. Where should the user profile ID be wired in?**

Put it in one shared place, such as your gateway or your API client wrapper. In the Anthropic Python SDK, setting `user_profile_id` is enough, because the SDK adds the `anthropic-user-profile-id` header for you:

```python
client = anthropic.Anthropic()

message = client.messages.create(
    model="claude-opus-5-6",
    max_tokens=1024,
    messages=[{"role": "user", "content": "Hello, Claude"}],
    user_profile_id=profile_id,
)
```

In this call to `claude-opus-5-6`, `profile_id` is the `uprof_` ID of the end customer's user profile. The wrapper should fetch it from your own record of the signed-in customer and should never accept it from the customer's client.